**Safety Cases API read routes and their permissions**

The Safety Cases API on Claude Models on Google Cloud (Anthropic managed) has four read routes, each with its own IAM permission:

| Route | Permission |
| --- | --- |
| `GET /v1/compliance/review/cases` | `complianceReviewCases.list` |
| `GET /v1/compliance/review/cases/{id}` | `complianceReviewCases.get` |
| `GET /v1/compliance/review/notices` | `complianceReviewNotices.list` |
| `GET /v1/compliance/review/items/{id}` | `complianceReviewItems.get` |

Each permission applies to every workspace in the organization, and `roles/claude.admin` is the only predefined role that includes them. Google Cloud records calls to these routes in Data Access logs, which are off by default.